Sagal Begum is used to git asking for her credentials when she pushes by hand. Now Claude is following up on her pull request in Claude Code, and the session reports `terminal prompts disabled`.

She has a watch running, which is Claude's ongoing work on a pull request after `/ship` or `/steward`. Git needed a sign-in for the remote and had no way to ask her for one. `Cannot prompt because user interactivity has been disabled` has that same meaning.

The remedy is to open a second terminal in her checkout and save a sign-in that git can use without asking. For `terminal prompts disabled` on GitHub, the command is `gh auth setup-git`. For the `Cannot prompt` message, she runs `git push --dry-run --no-verify origin HEAD` and signs in. Running `gh auth setup-git` or setting up a credential helper ends the watch, and typing `/steward` restarts it.